# Practice questions: Access Transparency scope and setup

Access Transparency records views of your data by Anthropic personnel as `anthropic_access` events in the Compliance API Activity Feed. The questions assume Enterprise Frontier Safeguards (EFS) or Enterprise Data Controls (in beta on Claude Platform).

**1. A workspace on Claude Platform on AWS has just had a customer-managed key attached. What happens to Access Transparency?**
It turns on automatically for that workspace and can't be turned off. Turning on EFS for the workspace is the other action with this effect on Claude Platform on AWS.

**2. The same organization has a second workspace with neither EFS nor a key. Does it get records?**
Only if Access Transparency is on for the entire organization. Otherwise it gets none.

**3. An administrator on Claude Platform on AWS needs the Compliance API on. Where is the control, and how soon can the feed be read?**
The **Compliance API** toggle is on the Compliance page of the Claude Console, at platform.claude.com/data-controls/compliance. After switching it on, wait about 1 minute and send the Activity Feed request again.

**4. A company offers EFS to its customers and runs two organizations. Which one follows different Access Transparency rules?**
Only the organization that carries the customers' traffic. The answer is the same on Claude Platform, Claude Models on Google Cloud (Anthropic managed) and Claude Platform on AWS.

**5. A feed contains no `anthropic_access` events. What has been shown?**
No access by Anthropic personnel appears for what Access Transparency covers, and an event could still arrive up to 2 business days after an access. On Claude Platform, the result reveals nothing about data in customer-owned storage, which currently has no Access Transparency record.